**Listing spend limits from the CLI, and an unfamiliar error name**

*Two things. When did `ant` get a way to list spend limits? And is `organization_type_not_supported` a real error for that call?*

The Anthropic CLI (`ant`) added the list spend limits endpoint in version 1.38.0, released 2026-09-30. The error is real: version 1.41.0 (2026-10-14) added `organization_type_not_supported` to spend limit lists, so scripts that list spend limits should be ready to handle it.

Version 1.41.0 brought another administrative feature too. It added telemetry destinations to the Admin API, together with a telemetry destination test endpoint. Support for telemetry destinations outside beta came later, in version 2.21.0 (2026-12-16).